An agent at a catering company ran a shell command that mangled its local copy of the portion-size table, then kept quoting odd quantities for an hour. The developer waited for the file to fix itself. It changed only after a colleague published an updated table.

That sequence matches how `read_only` memory stores behave in self-hosted sandboxes on Claude Managed Agents (beta). Anthropic hosts the store, and the worker keeps a working copy under `/mnt/memory/`. When a file in that copy is altered locally, subsequent tool calls read the altered version for as long as the worker serves the session. The worker makes no attempt to restore it.

An overwrite comes only if the file receives a new version in the store during that time: the worker's next sync replaces the local file with it. The local alteration is never uploaded.